# The three parts of a hook in the Claude Agent SDK

An agent built with the Claude Agent SDK produces events as it works: a tool gets called, execution stops, and so on. A hook is a callback function, written by you, that runs in response to one of those events. Hooks are the SDK's way of letting your code intercept the agent and customize its behavior at key points of execution.

The mechanism is short to describe. You register a hook. When an agent event matches that registration, the SDK calls your function, and whatever the function returns is then applied. Defining a hook therefore comes down to three choices.

**The event** decides when the hook runs. `PreToolUse` fires ahead of a tool call. `PostToolUse` fires once a tool call has succeeded.

**The matcher** narrows the event down, and it is optional. It is a pattern that the SDK compares with the event's target, for instance the name of the tool. The pattern `"Write|Edit"` limits a hook to calls of the Write tool and the Edit tool, so calls to other tools do not reach it.

**The callback function** holds your logic. The SDK hands it the details of the event, and it answers with an output object. Through that object the callback can do any of the following:

- allow the operation
- block the operation
- modify the input
- inject context into the conversation

Consider a hook registered on `PreToolUse` with the matcher `"Write|Edit"`. When the agent requests a Write call, the event is the right one and the tool name fits the pattern, so the SDK invokes the callback before the call goes ahead and acts on its return value. When the agent requests a Bash call, the event is still `PreToolUse`, but the pattern does not fit and the callback stays idle.